Rosa runs a small kitchenware brand that advertises on both Amazon and Walmart. She already works in Claude for much of her day and wonders whether she could manage advertising on both retailers from there.

Adspirer Retail Ads, a plugin listed in the Claude plugin marketplace on claude.com, is meant for this. Its listing says it lets users run Amazon Ads and Walmart Connect retail media from Claude. Retail media here means the advertising bought on those two retailers' ad platforms.

The plugin works through Adspirer's hosted Retail Ads MCP server. MCP stands for Model Context Protocol, and "hosted" means that the server is Adspirer's, run as a service. Both of Rosa's channels, Amazon Ads and Walmart Connect, are covered by this one plugin. She can find the listing at https://claude.com/marketplace/plugins/adspirer-retail-ads.